Processing a lot of news articles was one of the needs Brian Impact Foundation weighed when choosing a large language model. Project director Soomin Syd Kim said a long context window was significant for that reason. According to Anthropic's case study, she was drawn both by Anthropic's focus on safety and by the capabilities of its model, Claude.